# Troubleshooting: Skills or "Add" Missing When Uploading the Scientific Problem Selection Skill

**Applies to:** individual users of Claude.ai who are adding the Scientific Problem Selection skill, a workflow that helps scientists choose and refine research problems.

## The normal procedure

An individual user adds the skill this way:

1. Download the ZIP file for the scientific-problem-selection skill.
2. Open skills in Claude and select Add.
3. Choose the upload option.
4. Select the skill zip file.

## Symptom

The procedure stalls at step 2, because skills do not appear in Claude or because there is no Add option to select.

## What to check

Search Settings for "Code execution" and make sure that it is on. With code execution on, go back to skills, select Add, and continue with the upload option and the zip file.

## On a Team or Enterprise plan

Users on a Team or Enterprise plan should contact their team admin when skills or Add are missing.

The organization has its own settings for this. An Organization Owner who is preparing to add the Scientific Problem Selection skill for a Team or Enterprise organization opens Organization settings, searches for "Skills", and clicks the first result. There the owner makes sure that two switches are both turned on, one for skills and one for code execution.

## Summary

| Situation | Action when skills or Add are missing |
|---|---|
| Individual user | Search Settings for "Code execution" and make sure it is on |
| User on a Team or Enterprise plan | Contact the team admin |